An admin whose macOS managed preferences profile puts the cleanup-period values under `Settings` will find them ignored, just as they were prior to 2.1.341. The solution is to place them outside `Settings`. Claude Code 2.1.345 brought back this handling, and it applies to two keys: `cleanupPeriodDays` and `desktopSessionCleanupPeriodDays`.